**Naming the program in `sshHostCommands` `command`, by platform**

An `sshHostCommands` entry lets Claude Desktop run your tool to create a remote machine, and its `command` field names the program differently on each platform. On macOS and Linux, use either an absolute path or a name on the `PATH` that the user's login shell exports. On Windows, give the absolute path of an `.exe`, `.cmd`, or `.bat` file, beginning with the drive letter. Because the setting is JSON, write each Windows backslash twice or use `/` in its place:

```json
"command": "C:\\Tools\\acme-dev.exe create"
```

The path and tool name here are placeholders.